While wiring a meal-planning assistant to the Claude API, a developer wants to choose what happens when Claude's earlier reasoning no longer matches an edited chat history. She typed the option's name from memory and is unsure she has it right.

The setting belongs to preserved thinking, which checks that the conversation before a replayed `thinking` block is unchanged. Its one documented name is `block_binding.prefix_mismatch_behavior`, nested under the request's `thinking` configuration, and production code should spell it exactly that way. It takes `"error"`, which makes an edit fail loudly, or `"drop_block"`, which drops the mismatched block and lets the request succeed.

This fragment goes inside the `thinking` object:

```json
"block_binding": {
  "prefix_mismatch_behavior": "drop_block"
}
```

The related beta, `thinking-binding-controls-2026-08-01`, goes in the `anthropic-beta` header on the Claude API.